Some coding work should start without anyone sitting at the keyboard, whether at scheduled times, after something happens on GitHub, or when another system sends an HTTP request. Claude Code on the web, at claude.ai/code, covers these cases by letting a user save a prompt together with connectors and at least one repository as a single configuration that runs unattended. That saved package is called a routine.